To run managed-agent sessions in one container each on Cloudflare, a developer first gathers some tools and accounts. On the Cloudflare side, the account must have Containers enabled. Locally, the machine needs Node 20+, `jq`, and the `ant` CLI at 2.0 or later. For authentication, either an exported `ANTHROPIC_API_KEY` or a single `ant auth login` is enough. These are the requirements of the Cloudflare Containers demo in the claude-quickstarts repository.